A lab-automation agent on the Claude API kicks off a long plate scan and carries on with other work. While the scan runs, the conversation reaches its token threshold and goes through compaction. When the scan finishes, the developer's code overwrites the earlier status result with the final readings. The next request fails with an error that includes `The block is bound to a different conversation`.

The scan was an async tool call that was running during compaction at a token threshold. Editing or removing such a call afterward is one cause of this error.

The agent should treat that part of the history as fixed. The call and its latest result stay untouched in `messages`, which the C# and Go SDKs name `Messages`. Any later result, such as the final readings, goes in a new block.